A Team plan admin who wants to stop Claude from looking up two-step verification codes during browser tasks can do so in Organization settings. No step is needed to enable the capability, because it starts out switched on for Team plans. The default and the admin control both apply to the feature Anthropic announced for Team plans on December 18, 2026: having Claude find verification codes.